**How tool use developed in the Anthropic Python SDK, 2024 to 2025**

Tool use lets Claude ask an application to run a function. The request appears as a `tool_use` block, and the application answers with a `tool_result` block. The Anthropic Python SDK gained this feature in stages.

The beta arrived in version 0.23.0 (2024-04-04). Version 0.26.0 (2024-05-16) extended it with three additions: the `tool_choice` parameter, image blocks inside `tool_result.content`, and streaming for `tool_use` blocks. Two weeks later, version 0.27.0 (2024-05-30) made tool use generally available, on third-party platforms as well.

That same release refactored both message streaming and tool streaming to an event iterator structure. Version 0.28.0, also dated 2024-05-30, removed the old `event_handler` streaming API as a breaking change, and version 0.43.0 (2025-01-14) later supplied streaming helpers for beta messages.

Two releases gave developers ways to restrict tools, and they are easy to confuse. Version 0.35.0 (2024-10-04) supported disabling parallel tool use. Version 0.49.0 (2025-02-28) supported disabling tool calls.

Other releases widened the range of capabilities. Version 0.37.0 (2024-10-22) introduced the `computer-use-2024-10-22` beta, and it also brought the messages beta to the Bedrock and Vertex clients. Web search capabilities for the Claude API followed in version 0.51.0 (2025-05-07). Version 0.52.0 (2025-05-22) then added the code execution tool and the MCP connector, together with the Files API and the Claude 4 models.